An engineering manager sees her developers running several coding agents each, while pull requests pile up waiting for someone to read them. Anthropic hit the same wall. In his July 21, 2026 article "How Anthropic secures its AI-native software development lifecycle," Deputy CISO Jason Clinton said that, in his experience, the test or continuous integration (CI) stage quickly becomes the most painful bottleneck for teams in an AI-native transformation. Once most Anthropic developers were using agentic coding tools and running multiple agents at one time, the team could only move as quickly as humans could review code.

Anthropic's response was to accelerate review by combining automated agentic reviews with automated deterministic ones, while reserving human review for regulated or truly critical code. Clinton stressed that human accountability remained central to the process.